The morning after his laptop was upgraded in place from Windows 10 to Windows 11, a sales manager named Victor opens his company's Claude app and finds his earlier chats, tasks, and settings missing.

His company installed Claude Desktop on third-party (3P) with the MSIX installer. On Windows 10, the app's data could be in the package folder:

```
%LOCALAPPDATA%\Packages\Claude_pzs8sxrjxfjjc\LocalCache\Local\Claude-3p\
```

After an in-place upgrade, the app uses `%LOCALAPPDATA%\Claude-3p\` and doesn't read that folder. Victor's data from before the upgrade can still be in the package folder, so IT should look there and back it up before any uninstall or reset of the MSIX package, either of which can delete it.

For the laptops still waiting, IT should back up each user's data before upgrading a Windows 10 device in place.